**What's the quickest way to raise the retry count for a long-running Claude tool loop in TypeScript, C#, PHP or Ruby?**

Set it when you construct the client. An async tools loop on the Claude Messages API sends requests while slow tool calls are still running, and with too few retries a short API overload could end the loop in the middle of that work. These lines create a client with 10 retries:

```typescript
new Anthropic({ maxRetries: 10 })
```

```csharp
AnthropicClient client = new() { MaxRetries = 10 };
```

```php
new Client(requestOptions: ['maxRetries' => 10])
```

```ruby
Anthropic::Client.new(max_retries: 10)
```

Watch the spelling: C# capitalizes `MaxRetries`, Ruby uses `max_retries`, and PHP nests `maxRetries` inside `requestOptions`.